A contractor joins a penetration-testing firm whose report-drafting tool runs on Claude Mythos 5.1. He has read about Claude Fable 5.2 and wonders which new model corresponds to the one the firm uses, and whether he can simply edit the config on Friday.

The matching model is Claude Mythos 5.2, the counterpart to Claude Fable 5.2 with the same capabilities. It is available only to organizations verified through Anthropic's verification programs, such as the Cyber Verification Program.

One step comes before the edit: confirming that the organization has access to Claude Mythos 5.2. Once that is confirmed, the Python change is:

```python
model = "claude-mythos-5-1"  # Before
model = "claude-mythos-5-2"  # After
```

Requests to `claude-mythos-5-2` follow the same baseline rules as requests to `claude-fable-5-2`. Adaptive thinking is always on, and the default effort level is `high`.